Test infrastructure, manifest and component configuration, module system globals, the replacement of deprecated APIs, and compliance with CSP (Content Security Policy) can all be addressed in a single run on an SAPUI5 or OpenUI5 app. These are the areas covered by the five-phase workflow that `/modernize-ui5-app` launches, a command that belongs to the UI5 Modernization plugin in the claude.com marketplace.